`BetaManagedAgentsMCPOAuthUpdateParams` is the `auth` shape for updating an MCP (Model Context Protocol) OAuth vault credential with the Claude API's beta Update a Credential endpoint. Its `type` is `"mcp_oauth"`. It has three optional fields: `access_token`, which replaces the stored OAuth access token and must be 1 to 8192 characters with no control characters; `expires_at`, the token's expiry; and `refresh`, the refresh token configuration. The credential's `mcp_server_url` is immutable.

```json
{
  "auth": {
    "type": "mcp_oauth",
    "access_token": "NEW_ACCESS_TOKEN",
    "expires_at": "2030-01-15T10:00:00Z"
  }
}
```